**Q: We have services in several languages, all using the plain Anthropic SDK client with a Bedrock bearer token. What are the URL and key settings called in each SDK?**

Every language sets the same two values to reach `bedrock-mantle`, Amazon Bedrock's Messages API endpoint for Claude: the base URL `https://bedrock-mantle.{region}.api.aws/anthropic` and your bearer token as the API key. The spelling varies:

| SDK | Standard client | Base URL | Token |
| --- | --- | --- | --- |
| Python | `Anthropic` | `base_url` | `api_key` |
| TypeScript | `Anthropic` | `baseURL` | `apiKey` |
| Go | `anthropic.NewClient()` | `option.WithBaseURL()` | `option.WithAPIKey()` |
| Java | `AnthropicOkHttpClient.builder()` | `.baseUrl()` | `.apiKey()` |
| C# | `AnthropicClient` | `BaseUrl` | `ApiKey` |
| PHP | `Anthropic\Client` | `baseUrl` | `apiKey` |
| Ruby | `Anthropic::Client` | `base_url` | `api_key` |
| Rust | `Client::builder()` | `.base_url()` | `.api_key()` |

Watch the capitalization: TypeScript uses `baseURL`, while PHP uses `baseUrl`. This setup handles bearer tokens only, not SigV4 signing.